**YELLOW or RED result from /triage-nda: what extra help does the reviewer get?**

For those two classifications (YELLOW is counsel review, RED is full legal review), the triage-nda skill in the Legal plugin of Anthropic's knowledge-work-plugins repository gives Claude additional instructions. Claude is to identify the specific person or role that should review the NDA, provided the organization has defined routing rules. It is also to include a brief summary of the issues so that the reviewer can quickly understand the key points. One further instruction applies only to RED NDAs: if the organization has a standard form NDA, Claude is to recommend sending that form as a counterproposal.